File locations in a Claude Code plugin manifest (`.claude-plugin/plugin.json`) are written as strings relative to the plugin root, for example `"./custom/commands"`, not relative to the `.claude-plugin/` folder. One field that takes a path in this form serves a plugin containing a mod: declarations for the mod's `$` nouns and `$.state` values live in a `.d.ts` file, and the manifest key that names the file is `types`.